A bid manager is assembling a long proposal for the largest deal of her year. She wonders whether it gets the same treatment as a three-line email or whether it receives extra handling.

The brand-voice-enforcement skill in Tribe AI's Brand Voice plugin for Claude Cowork names two agents to which Claude should hand work during content generation. Complex or long-form content is delegated to the content-generation agent, defined in `agents/content-generation.md`. High-stakes content is delegated to the quality-assurance agent, defined in `agents/quality-assurance.md`, for validation.

The two conditions are separate. One concerns how long or complex the piece is, and the other concerns how much depends on it. The bid manager's proposal is both lengthy and important, so it meets the condition for each agent. A short, routine email would meet neither condition.